**Questions and answers about the PopHIVE plugin for Claude**

*Who is behind the data?*
The Yale School of Public Health. PopHIVE appears as a plugin in the Claude marketplace at claude.com/marketplace/plugins/pophive, where it is offered as a way to reach the school's harmonized public health surveillance data for the United States.

*Where are the numbers calculated?*
On the server. The marketplace listing for PopHIVE says that every level, trend, rank and correlation is computed server-side, meaning the calculation happens on the service's end before a result is returned.

*What accompanies a result?*
Three things, by the listing's account: full provenance (the record of where a figure came from), caveats, and a deep link to the matching chart on pophive.org. A deep link is an address that opens a specific item on a site, in this case the chart that corresponds to the figure.

*Is any of the data private or tied to individuals?*
The listing states that all of PopHIVE's data is public, aggregate and de-identified.

*Which tools does the plugin provide?*
There are seven:

- `get_overview`
- `get_current_status`
- `get_trend`
- `get_map`
- `compare`
- `get_coverage`
- `get_data`

Six of the names begin with `get_`, and `compare` is the one exception.

*How is it added?*
The plugin's marketplace page carries an "Add to Claude" link, which opens in a new tab.